**If an answer from the Claude API has a citation attached, that means it's correct, right? We were going to skip reviewing those.**

Not quite. What a citation guarantees is the quote: the API copies `cited_text` straight from your document, so it is always real text from that document. Claude's own words beside the quote can still get things wrong.

Suppose Claude tells a customer, "You can return an opened blender within 30 days," and the citation's quote reads, "Opened blenders can be returned within 15 days." The policy says 15 days, and Claude's wording is the mistake. Compare the two whenever accuracy matters. The quote is there so that anyone reading the answer can check Claude's statement against the document itself.